Keeping a cached Claude prompt prefix around for an hour takes one extra key in the request. Whether the application runs on the Claude API, Amazon Bedrock, Claude Platform on AWS, Claude Models on Google Cloud or Microsoft Foundry, the longer duration is available, because it is offered wherever prompt caching is. It is priced above the standard 5-minute cache. The key is `ttl`, added next to `type` in `cache_control`:

```json
"cache_control": {"type": "ephemeral", "ttl": "1h"}
```